The business development lead at a logistics firm is eyeing a privately held competitor and doubts that a profile is worth producing when there is no share price to compare. The Corp Dev (Corporate Development) template of the S&P Global plugin's tear-sheet skill anticipates her case.

For private targets, the template says the profile leans heavily on its qualitative sections: Business Overview, Strategic Fit and Relationships. It describes this as expected and still highly valuable. Trading multiples are skipped for private companies. Her tear sheet would therefore rest mostly on what the target does, how its customers, products and competitors overlap with or complement an acquirer's, and which business relationships it has. A text-heavy result for a private company is the intended outcome of the template.